**How do I stop `ant beta:sessions connect --web` from launching a browser on its own?**

*I'd rather paste the link into a window of my choosing, probably a while later.*

Add `--no-browser`. The command still starts its local server and prints the URL of the Managed Agents session viewer, but opens nothing:

```sh
ant beta:sessions connect <session-id> --web --no-browser
```

Paste the link promptly, though. It works once, and only within two minutes. After a tab has opened it, reloading that tab is fine. Opening the session somewhere else requires running the command again, as does letting the two minutes lapse. The server keeps running until you press Ctrl+C.